After a reorganization at a travel agency, the booking team and the marketing team no longer share tools. Ingrid, who administers the agency's Claude API organization, wants to detach the marketing workspace from a service account while leaving the account in place.

The Claude API removes a workspace from a service account with a `DELETE` request that names both objects in the path. `{service_account_id}` identifies the service account and `{workspace_id}` identifies the workspace being removed:

```
DELETE /v1/organizations/service_accounts/{service_account_id}/workspaces/{workspace_id}
```

The request requires an OAuth access token with the `org:admin` scope, and Admin API keys are not accepted. Before sending it, Ingrid gets a suitable token by running `ant auth login --scope org:admin`; a workload identity federation rule can also supply one.